**Using a saved Claude Code task in a new worktree**

A scheduled task that you told Claude Code to keep across sessions has to be created again in any other folder where it should run, a new worktree included. With feature-flag fetching off, the task is saved inside the project, and a symlink in place of either the `.claude` directory or the storage file causes Claude Code to return an error. That storage file is `.claude/scheduled_tasks.json`.